**Q: I exported a fresh configuration from Claude Desktop's Setup window and `orgPluginSettings` came out as an array. Some of our machines run very old builds. Safe to deploy?**

Check versions first. Claude Desktop v1.40609.0 (2026-08-27) changed the Setup window's configuration exports and the published bootstrap JSON schema to write `orgPluginSettings` in array form for third-party (3P) deployments. Desktop versions before 1.15200.0 read only the older record form, and they do not enforce plugin tool locks when given the array. Update the fleet past 1.15200.0 before deploying the export.

Staying on the record form isn't a lasting fix. The same release deprecated it, accepting it until October 7, 2026. After that, an invalid `orgPluginSettings` entry makes that tool policy unavailable until it is rewritten.